Event listeners in a Zoom Video SDK app on Linux are registered at the very start, together with initializing the SDK client/context. Only after that is the session token generated or fetched from the backend. Joining the session and establishing media streams comes third, and the fourth stage is handling participant, media and control events while the session is active. This four-stage sequence is the lifecycle order given by the Video SDK Linux preflight runbook in the partner-built Zoom plugin of Anthropic's knowledge-work-plugins repository.